To search a Claude Code conversation with `Cmd+f` or select text in tmux copy mode as usual, the conversation should live in the terminal's own scrollback. The classic main-screen renderer keeps it there, in place of fullscreen rendering. You can reach that renderer with the `/tui default` command, or by setting the environment variable `CLAUDE_CODE_DISABLE_ALTERNATE_SCREEN` to `1`. If `CLAUDE_CODE_NO_FLICKER` or the `tui` setting says otherwise, the variable takes precedence. It has no reach over background sessions that you open from agent view, because those use fullscreen rendering in every case.